Viewing your own Zoom recordings, along with their transcripts, settings and registrants, is covered by a classic OAuth scope tied to seven APIs. They are List all recordings, Get meeting recordings, Get a meeting transcript, Get a meeting's archived files, Get meeting recording settings, List recording registrants, and Get registration questions. The Zoom plugin in Anthropic's knowledge-work-plugins GitHub repository names this scope `recording:read` in its `classic-scopes.md` file.